**A 400 error on a small allowance**

A recipe-scaling helper written in Go makes two or three tool calls per job, so its developer gives Claude Haiku 5.5 a 10,000-token allowance for the job. Every request fails with a 400 error, and switching to Claude Sonnet 5.6 changes nothing.

The value is under the floor. Task budgets, the beta Claude Messages API feature (header `task-budgets-2026-03-13`) that sets an advisory token total for an agentic loop, accept a minimum total of 20,000 tokens. That minimum is the same on every model that supports the feature, and anything smaller returns a 400.

The field is `TaskBudget.Total` in Go and C#, `taskBudget.total` in Java and PHP, and `task_budget.total` in the JSON request. The smallest accepted object is:

```json
{ "type": "tokens", "total": 20000 }
```